**Q: Earnings-analysis skill: what goes on which page of the report?**

The earnings-analysis skill, which belongs to the earnings-reviewer agent plugin in Anthropic's financial-services repository, lays out its earnings update report in this order:

- **Page 1:** earnings summary with rating, price target and key takeaways
- **Pages 2-3:** detailed results analysis
- **Pages 4-5:** key metrics and guidance
- **Pages 6-7:** updated investment thesis
- **Pages 8-10:** valuation and estimates
- **Pages 11-12:** appendix, which is optional

The report is a DOCX file of 8-12 pages. Complete page-by-page templates and formatting requirements are kept in the skill's file `references/report-structure.md`.